**The `mimeType` property of an MCP `Icon`**

`mimeType` is an optional string on the `Icon` interface defined in SEP-973, a Model Context Protocol (MCP) proposal created 2025-07-15. It acts as an override for cases where the server's MIME type is missing or generic. The value should be a valid MIME type for the icon file, such as "image/png" or "image/svg+xml".

```typescript
const icon: Icon = {
  src: "https://example.com/icon.png",
  mimeType: "image/png",
};
```